Two developers at a drone-mapping company are each stuck on a first step. One writes the C# desktop viewer and wants to know how the Claude API client library is distributed. The other writes the Rust image pipeline and wants a list of callable methods without reading through every source file.

For the viewer, the Anthropic C# SDK comes as a NuGet package. Its repository is `https://github.com/anthropics/anthropic-sdk-csharp`, where the classes and method signatures can be looked up.

For the pipeline, the Anthropic Rust SDK keeps its method signatures in a file called `api.md` in the repository at `https://github.com/anthropics/anthropic-sdk-rust`. That file is the place to check a signature before writing a call, including those for the beta Claude Managed Agents support, reached in Rust through `client.beta().agents()`. Both SDKs name their Managed Agents types with the `BetaManagedAgents*` prefix.